The Qonto plugin in the Claude marketplace brings a business account into Claude through Qonto MCP, whose tools for teams and memberships include:

```
create_team
create_membership
get_authenticated_membership
```

Alongside these, the plugin lists a tool named `get_attachment`. According to the listing, every action taken with these tools runs with the same access the user already has in the Qonto app.